Reviewing a pull request to `anthropic-sdk-typescript`, Marek sees that it rewords a string the model will read and changes what a streaming helper hands back at the end. He asks how far the TypeScript library has to stay consistent with its sibling libraries.

The repository's CLAUDE.md file says that matching the other Claude SDKs covers several things:

- header semantics;
- model-visible strings;
- helper shapes, such as the accumulated stream returning the non-streaming `Message`;
- where the TypeScript SDK has them, client-side policies such as the non-streaming `max_tokens`/timeout guard.

Both changes in the pull request fall inside that list. The reworded string is model-visible, and the return value of an accumulated stream is the file's own example of a helper shape. Marek asks the author to keep both in line with the other Claude SDKs.